**Claude Startups: what the program is and what membership includes**

Claude Startups is Anthropic's program for early-stage founders who are building on Claude. Its members get access to offers, tools, and events meant to help them run their business using Claude. Anthropic's program page reports that the current cohort, the group of members admitted so far, is full, but the program continues for current members.

Membership has three main parts. The first is the Claude Startup Stack, a set of offers on AI-native tools. These offers come from AI-native companies that build on Claude, and they span sales, design, data, meetings, and engineering. A member redeems each offer with a code in the Claude Console.

The second part is access to Anthropic's Applied AI team through group sessions held every other week. The third is invitations to Claude Startup events, hackathons, and community meetups.

Events connected with the program come in three kinds, sorted by where they originate:

- **From Anthropic.** Anthropic's team hosts Founder House, Founder Days, Builder Days, and hackathons.
- **From the community.** Founders building with Claude organize meetups and demo nights.
- **From anywhere.** Online content consists of livestreams, AMAs (ask-me-anything sessions), and on-demand sessions that founders can watch on their own time.